`client.messages.parse()` can raise a JSON error in Python and TypeScript when it reads a structured outputs response from Claude Opus 5.6, so calls to it need error handling. Two more reading rules apply. The JSON output comes from the last `text` block, because an earlier block can hold unfinished JSON. Values are read by key, because optional fields, along with all fields of a strict tool's input, can come in any order.